**Q: IT changed something, and now Claude no longer opens by itself in the decks I use it in. I liked that! Is it gone for good?**

No. Your admin has probably added `auto_open.default_on` to `disabled_features`, the key that controls add-in features. For Claude for Excel, PowerPoint, and Word, that slug only changes the default, and you can turn the behavior back on. In the add-in's settings, look under **Auto-open Claude**:

- **In files where you've opened Claude** turns auto-open back on for your own files.
- **In this file** turns it on for that one file.

Anyone who had already made a choice with **In files where you've opened Claude** before the admin's change keeps that choice in force on their device.